**Checking for the unified Claude experience**

The unified Claude experience, which merges chat and Claude Cowork into one conversation, can be identified from the message box. After opening Claude, look for options labeled **Chat** and **Cowork**. If both are shown, the unified experience hasn't been enabled for that account yet. The check reflects the individual account, since accounts on the same plan can differ.